Priya maintains a set of skills for her company's support tooling. Last week she published a revision of one skill that contained a broken instruction, and she wants that single revision gone while the skill's other versions stay where they are.

The Claude API has an operation for this, listed in the beta API reference as Delete Skill Version. It removes one version of a skill. The request uses the HTTP `DELETE` method on a path that names both the skill and the version:

```
DELETE /v1/skills/{skill_id}/versions/{version}
```

Priya puts her skill's identifier in place of `{skill_id}` and the identifier of the faulty revision in place of `{version}`. A successful call comes back with status 200 and an object whose `type` is `skill_version_deleted`.